**I assumed Claude's published DeepSearchQA and BrowseComp numbers came from one identical setup. Is compaction on for both?**

No, the two benchmarks are reported differently. As the Claude Cookbook's agentic search guide described it on June 25, 2026, the latest Claude model card reported DeepSearchQA without compaction. That model has a 1M-token context window, so a task with a 1M budget fits in a single window. BrowseComp was reported with compaction enabled and a total budget of 3M tokens.

Compaction here means the Messages API's server-side beta feature (`compact-2026-01-12`), where a separate model call summarizes the history at a set threshold. The budget is `task_budget.total` (beta `task-budgets-2026-03-13`), Claude's cumulative output budget across turns and compactions.